# Worked example: one search and two fetches in Claude for Government

An administrator has entered one pattern in **Allowed network hosts**, the Config page setting that holds Claude Desktop's egress allowlist:

```
*.example.com
```

The setting also takes exact hostnames, or `*` to permit all outbound traffic. A member in Chat then asks Claude to search for a topic and read two pages.

**The search.** Web search isn't subject to the allowlist. The request leaves the device through the agency's proxy and goes to the Claude for Government service. The service then calls the search provider, and that onward call originates inside the FedRAMP High boundary. The member is asked to approve the search. Choosing **Always allow** would suppress later search prompts, unless the administrator has turned on **Require approval for each search** on the **Web search** card. The equivalent sub-settings for the other built-in tools are **Require approval for each fetch** and **Require approval for each command**.

**The fetches.** The host-side web fetch tool in Chat and Cowork is governed by the allowlist. A page on `docs.example.com` matches the wildcard pattern, and a page on `www.example.org` does not. The same list applies to Cowork shell commands and package installs in the sandbox virtual machine, and to sandboxed Code session shell commands on macOS and Linux. Connector traffic is outside it.

**With the list cleared.** If the list were empty or unset, both fetches would fail, as would package installs from the governed tools. Claude Desktop versions earlier than 2.37337.0 leave two destinations reachable for those tools: the Claude for Government service address and the host of a configured **Telemetry endpoint** collector.